Why does a log line reading "Thinking:" end with nothing after it? When the Claude API request went to Opus 4.7 or later, Sonnet 5 or later, Fable 5/5.1/5.2 or Mythos 5/5.1/5.2, the answer is the default: thinking text is omitted, which leaves `block.thinking` empty. Summarized thinking text has to be requested. In the Python SDK, the request does so through the `display` key, written as `thinking={"type": "adaptive", "display": "summarized"}`.